Claude Code tells Claude to add a `Co-Authored-By` trailer to commits and a footer to pull requests. An agent on the Claude Agent SDK may need different wording there, or none. Supplying your own text changes the wording, and supplying empty strings removes both. The two settings keys that take those values are `attribution.commit` and `attribution.pr`, shown here in the Python SDK's `settings` option with both emptied:

```python
settings='{"attribution": {"commit": "", "pr": ""}}'
```